**Can my Docker Compose server just use the VM's cloud role for the Files API bucket?**

*I'm turning on the Files API for self-hosted Claude Managed Agents on Docker Compose, with a bucket as storage. The VM already has a cloud role attached. Do I simply grant that role access to the bucket?*

No. On Docker Compose, a bucket that serves as the file store (the place where the server keeps each file's contents) needs a credential of its own, and you pass that credential to the server. Leave the host's cloud role out of it, since code in an agent's session could take that role and get to all of the stored files. The Files API is in preview on self-hosted servers and stays off until you provide a file store.